**Q: Beginner question: what's the shortest complete Python script that gives Claude a plain JSON schema and ends with a dict I can use?**

Call `messages.create()` in the Anthropic Python SDK with the schema in `output_config`, find the text block, and decode it. This uses structured outputs, which make the response follow your schema.

```python
import json
import anthropic

schema = {
    "type": "object",
    "properties": {
        "name": {"type": "string"},
        "demo_requested": {"type": "boolean"},
    },
    "required": ["name", "demo_requested"],
    "additionalProperties": False,
}

response = anthropic.Anthropic().messages.create(
    model="claude-opus-5-6",
    max_tokens=1024,
    messages=[{"role": "user", "content": "Extract: John Smith wants a demo."}],
    output_config={"format": {"type": "json_schema", "schema": schema}},
)
contact = json.loads(
    next(block.text for block in response.content if block.type == "text")
)
print(contact)
```

The `next(...)` expression picks the first block whose type is `"text"`, and `json.loads()` turns it into a dict such as `{'name': 'John Smith', 'demo_requested': True}`.